An office manager notices that ordinary workspace notifications are being marked as dangerous and asks what it takes to get such an error fixed. Anthropic's case study on Doppel recounts a case like this. Routine Google Workspace notifications were being flagged as malicious across customer mailboxes. The cause was that Doppel's classifier leaned too heavily on a mismatch between the sender and the name in the signature. Doppel's self-healing loop, which uses Claude to diagnose misses and propose detection changes, proposed a change to the rubric, checked that the change generalized and scored it against the evals. The patch was ready within hours of the initial miss, and no action was required from the customer.